**Q: X.509 extensions for a self-made root on a Claude Enterprise MCP tunnel: what's the required set?**

Your own certificate authority (CA) certificate needs three:

| Extension | What it must be |
| --- | --- |
| `BasicConstraints` | `CA:TRUE`, and marked critical |
| `KeyUsage` | Must include `keyCertSign` |
| `SubjectKeyIdentifier` | Must be present |

Check the critical flag separately, because `CA:TRUE` in a non-critical `BasicConstraints` misses the requirement. The `SubjectKeyIdentifier` matters later as well: a server certificate that you issue must carry an `AuthorityKeyIdentifier` that matches it. All three extensions apply to your CA under either certificate option, **Your own CA** or **Your own server certificate**, on an MCP tunnel in Claude Enterprise.